**Relaying a decision at the end of a tool round**

A decision is made while an agent's tools are running, and the application attaches it after the tool results so that Claude can act on it. Written with no lead-in, the note risks being ignored, and handoff notes in the same spot share that risk. Opening with a line that says what the note is addresses this. The Claude API model that calls for the precaution is Claude Opus 5.6.